# Questions developers ask about Code Review for Claude Code

Code Review for Claude Code comments on GitHub pull requests (PRs) for organizations on Team and Enterprise plans. Organizations with zero data retention enabled can't use it.

**Can it stop my PR from merging?**
No. A review doesn't block a PR, and it doesn't approve one either. Whatever review workflow your team has today continues unchanged.

**What do the colored markers mean?**
They give the severity of each finding. 🔴 Normal is a bug that should be fixed before merging. 🟡 Nit is a minor issue that is worth fixing but isn't blocking. 🟣 Pre-existing is a bug already in the codebase that your PR didn't introduce.

**Does a 🔴 finding change the PR's approval state?**
It doesn't. The marker tells you that the bug should be fixed before the merge, but Code Review itself takes no approving or blocking action.

**How does it limit false positives?**
Multiple agents work on the diff and its surrounding code in parallel, each assigned a different class of issue. A verification step then compares their results with the code's actual behavior and filters out the ones that don't hold up.

**Why didn't it mention my formatting or my missing tests?**
The default focus is correctness, meaning bugs that would break production. Formatting preferences and missing test coverage fall outside that default.

**Can we make it check more?**
Yes. Adding guidance files to the repository expands what Code Review looks for.